**Q: I hit Ctrl+U in Claude Code to delete back to the start of the line, and my whole multi-line prompt vanished! Bug? Can I get it back?**

Press `Ctrl+Y` to restore it. What you saw matches a deliberate change in Claude Code 2.1.111 (April 16, 2026). Before that release, `Ctrl+U` deleted to the start of the line, as you expected. Version 2.1.111 made it clear the entire input buffer, meaning everything typed in the prompt, with `Ctrl+Y` as the way to bring the text back.

A neighboring shortcut changed in the same release. `Ctrl+L`, which clears the prompt input, began forcing a full screen redraw as well.